**When and where was Claude Founder House scheduled, and what was on the agenda?**

Anthropic's Claude Startups page listed Claude Founder House San Francisco for October 6–8, 2026, during SF Tech Week. Anthropic described it as "built for the next generation of great AI companies." The listing invited founders to cowork with the Anthropic team, to join a number of talks and workshops, and to close out the week with the Founder Salon. Founder House is one of the event types hosted by Anthropic's own team, along with Founder Days, Builder Days, and hackathons.